**Replacing a hard-coded throttle value**

A customer review summarizer for a shoe store slows itself down using a number that someone typed into a config file months ago. The developer wants the real figure and isn't sure whether Google or Anthropic holds it.

For Claude Models on Google Cloud (Anthropic managed), Anthropic manages the rate limits, and there are two ways to see them. A person can open the Claude Console and visit `platform.claude.com/spending/rate-limits`. A program can call the Rate Limits API, which is available on this offering for reading limits, so the summarizer can load the values at startup and drop the stale constant.

The rate limit endpoints use the base URL without the workspace. API keys, including Admin API keys, aren't supported on this offering, so the call authenticates with Google Cloud credentials.